Picture a data loss prevention job that finds content breaking a rule and removes it through the Compliance API. If the job has not saved a copy, nothing can be recovered, since there is no grace period for undoing the removal. The operation is a hard-delete, controlled by whoever calls the `DELETE` endpoint and permanent once done. Such a job should fetch the content, place it in an archive, and only then delete it.